**The options object of `test()` for Claude Code mods**

`test()` from `claude-code/testing` accepts an optional object between the test's name and its body. In a TypeScript test for a Claude Code mod, that object gives the test more time through `timeoutMs` and sets the mod's configuration through `options`. It also takes a `plugins` array, which comes into play when the mod under test is a policy mod.

```typescript
test(name, { timeoutMs, options }, body)
```